Reviewers of a Model Context Protocol (MCP) Specification Enhancement Proposal (SEP) should be able to follow included setup instructions and run the proposed behavior themselves. What they run should demonstrate that the core functionality matches its description and that the API design is both practical and ergonomic, and it should bring edge cases and implementation problems to light. These are the expectations for the SEP's working prototype, which must exist before the proposal can be accepted.